Key presses can reach a desktop through mouse actions in the Anthropic Python SDK's computer toolset (`computer_toolset_20260801`, beta). A click, a scroll or a drag may carry a `text` value that is delivered to the driver and is able to press any key, even when `type`, `key` and `hold_key` are turned off. A driver's `left_click`, for instance, receives it as `input.text`:

```py
def left_click(self, context: BetaToolsetCallContext, input: BetaComputerLeftClickInput) -> None:
    self.backend.click(input.coordinate, input.text)
```

The place to catch these calls is the `confirm` callback, the constructor option consulted before each action, which should prompt whenever a call carries `text`.